If an automation registers a Slack channel and stores instructions for it, yet Claude hasn't appeared in that channel, nothing has necessarily failed. Adding Claude to the channel in Slack is outside what this step does. The step is channel setup in the Claude Tag API (beta, for Claude Enterprise organizations), and its effects are an API ID and stored settings for Claude Tag, Claude's teammate role in Slack.